Immersive mode and camera mode are two modes of the Zoom Apps Layers API, and they differ first in scope. The camera mode example in the `zoom-apps-sdk` skill of the partner-built Zoom plugin, kept in the `anthropics/knowledge-work-plugins` repository, draws the line this way: immersive mode controls the entire meeting view, while camera mode affects only the user's own camera feed. An app enters the narrower of the two by passing `view: 'camera'` when it starts the rendering context.

```javascript
import zoomSdk from '@zoom/appssdk';

await zoomSdk.runRenderingContext({ view: 'camera' });
```